Dev is building an assistant for a startup CEO and needs a working Python skeleton that asks for a proposal, acts on nothing, and keeps every streamed message for later processing.

The Claude Cookbook "chief of staff agent" notebook, published September 12, 2025, shows this with the Claude Agent SDK in plan mode, where the agent plans without executing actions:

```python
from claude_agent_sdk import ClaudeAgentOptions, ClaudeSDKClient

MODEL = "claude-opus-5-5"
PLAN_PROMPT = "Restructure our engineering team for AI focus."
messages = []

async with ClaudeSDKClient(
    options=ClaudeAgentOptions(
        model=MODEL,
        permission_mode="plan",
        cwd="chief_of_staff_agent",
        setting_sources=["project"],
    )
) as agent:
    await agent.query(PLAN_PROMPT)
    async for msg in agent.receive_response():
        messages.append(msg)
```

`permission_mode="plan"` turns plan mode on, and `cwd` points at the directory holding the agent's `CLAUDE.md` memory file. `agent.query` sends the prompt, and `agent.receive_response()` streams the messages back. The notebook's real prompt is longer, adding company context and output instructions.